The Explanatory Output Style plugin, Anthropic's recreation of Claude Code's deprecated Explanatory output style, needs no additional configuration. Once installed, it activates automatically at the start of every session. Its README pairs this with a warning: the plugin's additional instructions and output cost tokens, and users should not install it unless they are fine with that cost.